`SessionID` in the C# and Go SDKs, `sessionId` in Java and `sessionID` in PHP are spellings of one field, `session_id`, on a deployment run in Claude Managed Agents (beta). A deployment run records one attempt by a scheduled deployment to start an agent session. When the attempt succeeds, an active session is generated and this field identifies it. The session's later progress is followed through its session events, which arrive over the event stream or by webhooks.